**What should a playground from the claude-plugins-official playground skill show when it first opens?**

It should already look good. The playground skill, part of the playground plugin in Anthropic's claude-plugins-official repository, requires sensible defaults for the interactive HTML playgrounds that Claude builds. Having no defaults or presets is on its list of common mistakes, because the page then starts empty or broken on load. Beyond the defaults, each playground must include 3-5 named presets. A preset snaps all of the controls at once to a cohesive combination, which gives the user several complete starting points to choose among.